Change review at a veterinary-clinic scheduling company has one rule: nothing reaches the Kubernetes cluster until someone has read the exact manifests. The team wants Claude Enterprise to call its internal appointments MCP server, so it is deploying an MCP tunnel, whose stack ships as a Helm chart (Helm 3.19 or later).

Rendering the chart satisfies that rule. From the directory holding `values.yaml`, fill in the chart version and digest that were already verified:

```bash
helm template mcp-tunnel \
  oci://us-docker.pkg.dev/anthropic-public-registry/charts/tunnel:<chart-version>@<chart-digest> \
  -n mcp-tunnel \
  -f values.yaml > rendered.yaml
```

The reviewer then opens `rendered.yaml` and confirms that every `image` carries a verified digest. One exception applies on networks with a forward proxy: an image that the team built on top of a verified one shows the team's own digest.